# Architecture decision record: screenshots in a UI-testing agent on the Claude API

**Context.** Our agent runs on Claude Mythos 5.2, a model with preserved thinking: the API checks every replayed `thinking` block against the conversation sent before it, and an edit to that conversation drops later reasoning or fails the request. The agent sees two kinds of image: screenshots taken by its capture tool and mockups that testers paste into chat. It also reads long console logs.

**Decision 1: all sizing happens at ingestion.** Logs are truncated, images are downscaled and tokens are counted before the first request that carries them. After that the client never touches them. Later reduction uses server-side context editing (tool-result clearing or thinking clearing) or server-side compaction, which the check does not treat as edits.

**Decision 2: screenshots travel in the `tool_result`.** Placement determines whether an image can be removed safely. Inside the result of the tool that produced it, context editing can clear it together with old tool results. An image in an ordinary user turn has no server-side pruning.

**Decision 3: no client cap on mockups for now.** The preferred order is downscaling first, as the one lossless option, then `tool_result` placement, then a client-side cap when nothing else works. Downscaling currently makes it affordable to keep every mockup.

**If a cap becomes necessary.** The stripped set must be a deterministic function of the append-only history, and stripping goes down to the cap minus a headroom, so a crossing occurs once every N images. We will tell product owners that headroom lowers the frequency only: each crossing is an edit that forfeits the reasoning after it.

**Rejected.** The Files API (`file_id`) as a size control. It addresses byte drift between turns and is not a cap.